Before a Monday meeting, a junior analyst at a small fund is told to prepare a one-page profile of a coin that a partner heard about over the weekend. She needs the basic numbers and some measure of how risky the asset looks.

Token lookup in the Nansen plugin for Claude covers both parts. For any token, the plugin can return price, market cap, supply, holders, volume and liquidity. It also supplies Nansen's quantitative momentum and risk scores, which are Nansen's own measures, so she attributes them to Nansen in her profile. After signing in with a Nansen account, she asks Claude about the token, and Claude answers with live Nansen onchain data. The plugin's tool list includes `token_info`, `token_current_top_holders` and `token_quant_scores`, which are among its 13 read-only data tools that use Nansen API credits.